**Our tests are on NUnit 2 and we're moving to modern .NET. My understanding is that modernize-brief will make the test migration its own first phase. True?**

True, provided the delta catalog (`DELTA_CATALOG.md`) shows that the test framework or runner does not support the target. For an uplift, a same-stack version bump, the code-modernization plugin's modernize-brief command treats the test harness as a prerequisite, not a leaf of the build graph, and migrating it becomes Phase 1 by itself. The command's examples include NUnit 2 or MSTest v1 on modern .NET, JUnit 4 without the vintage engine, and `nose` on Python 3.

This is one of three overrides to leaf-first ordering. The uplift command re-applies all three at execution, and the brief and the uplift command must never disagree about them.